**`download_dir` must not overlap an upload root**

`download_dir` (TypeScript: `downloadDir`) names the download directory in the file policy of the browser toolset, in beta in Anthropic's Python and TypeScript SDKs. The policy raises a configuration error if this directory is an upload root (a directory allowed for uploads), is inside one, or contains one. The check can miss a symlink. Make sure no symlink makes the download directory identical to an upload root or places one of them inside the other.